**The citation quotes things the answer never mentioned**

*Using `claude-opus-5-6` on the Messages API, I sent a `search_result` with one block covering API keys and rate limits. The answer's cited sentence only discusses keys, yet `cited_text` includes the rate limits. Did something go wrong?*

Nothing went wrong. For search result citations, the text block is the smallest unit that can be cited. `claude-opus-5-6` cites entire blocks of the result's `content` array rather than substrings inside a block. The `search_result_location` citation identifies its target with `start_block_index` and `end_block_index`, and `cited_text` is the complete text of that slice. It can therefore hold more than the answer used. Putting keys and rate limits in separate blocks would let a citation cover only one topic.